**"Combinations by configurations" is a heading in the latency search report. What goes under it?**

Three things: what the first pass dropped, the number on which each drop was made, and what was left out.

The heading belongs to the report of a measured latency search, in which many changes to a Claude API workload are weighed on an eval. A configuration is one choice of model, effort and thinking taken together. A combination is a set of other changes switched on at once and tried on the best configurations. A pass runs a set of configurations over the same tasks, interleaved, always with the baseline (the current setup) among them. Writing "dropped early" is incomplete without the figure behind that decision.